**`inbound-cidrs` and `ssl-policy` on the Claude apps gateway Ingress**

Two annotations harden the Ingress that fronts Claude apps gateway on Amazon EKS, where the AWS Load Balancer Controller provisions the internal load balancer. `alb.ingress.kubernetes.io/inbound-cidrs: <your-corporate-cidr>` makes the controller-managed frontend security group admit only your corporate network, replacing its default of `0.0.0.0/0`. `alb.ingress.kubernetes.io/ssl-policy: ELBSecurityPolicy-TLS13-1-2-2021-06` keeps the listener from falling back to the legacy default policy, which accepts TLS 1.0 and 1.1. Both are part of the AWS working example for customer-managed infrastructure.